Claude Managed Agents runs an agent loop under the hood. In that loop Claude reasons about the task, calls a tool, reads the result, and repeats the cycle until the job is done. The loop is the same one many agent developers have written by hand, but Managed Agents hosts it on Anthropic's infrastructure, so the developer does not have to run it.